**Which Workspaces can't take a user profile?**

The default Workspace of a Claude API organization never has a user profile attached. A Workspace with an External Key, meaning a customer-managed encryption key configuration, is also excluded when that key isn't bound to the user profile being attached. Both limits apply to `user_profile_id`, the optional string in the body of Update Workspace, `POST /v1/organizations/workspaces/{workspace_id}`, in the beta organization API.